Claude Code artifacts, the shareable web pages built from a session, have several uses that Anthropic suggested for engineers and designers on June 18, 2026. Software engineers can request a pull request (PR) or bug walkthrough pulled from the diff and the code around it. Designers and frontend engineers can request several UX variations of a screen, each built from the team's real components so the chosen one is shippable. Staff engineers and architects can request a map of a service drawn from the real import graph.